**Changes to members' use of Claude in Claude Academy**

Whether members may use Claude in Claude Academy is an organization setting, and a change to it produces a compliance activity. Fetch activities through the Claude API endpoint `GET /v1/compliance/activities` and examine the `updates` inside `ClaudeOrganizationSettingsUpdated` objects. The new value is `current_value`, the old value is `previous_value`, and each can be a boolean, null, or absent. The `type` that marks this particular setting is `claude_academy_inference_enabled`, and its object is named `ClaudeAcademyInferenceEnabled`.